Standard Contractual Clauses in their applicable version and module, the UK Addendum or IDTA, BCRs, and derogations are all offered as examples of mechanisms for international data transfers. For SCCs, the version and module that apply are part of what has to be identified. These examples guide Claude as it works out which mechanism a Data Processing Agreement's transfer route requires or allows, and they come from the `dpa-review` skill of the privacy-legal plugin in Anthropic's claude-for-legal repository.